A technical writer is drafting the onboarding guide for new hires at a game studio. She has reached the part about the security scanning that the team uses with Claude Code and asks a colleague which commands people should memorize for everyday work.

There are none to list. Once the Semgrep plugin for Claude Code is set up, it works automatically and needs no additional commands for day-to-day use. Two things happen by themselves: security scans run in the background on every code change, and Claude receives secure coding guidance with each prompt.

The condition is that setup has been completed. Her guide therefore needs only the step that follows installation, which configures Semgrep and authenticates the new hire's account:

```
/semgrep-plugin:setup_semgrep_plugin
```